**What a prompt evaluation workflow provides**

A prompt evaluation workflow gives you an objective way to measure and improve the prompts you write for Claude. It replaces subjective judgment with scores produced by a grader, a step that rates the quality of each response. Claude Academy's Claude with Amazon Bedrock course makes the underlying point plainly: after you draft a prompt, you don't know whether it is effective until you evaluate it with some objective methodology.